# Questions team leads ask about adopting Claude Code

**Few of our developers have installed Claude Code. What helps most?**
Look at installation first. Where a company has a custom development environment, offering a "one click" install of Claude Code is key to spreading adoption through the organization.

**What should someone try on their first day?**
Keep the work small and supervised. Asking Claude Code questions about the codebase is a good start, and so is a modest bug fix or feature request.

**How closely should a beginner supervise it?**
Have the new user ask Claude Code for a plan, review Claude's suggestions, and say so whenever the direction is wrong.

**When can people let Claude Code work more on its own?**
That comes with experience. Users who understand this new paradigm better become more effective at letting Claude Code run more agentically.

**Our bug reports live in a ticket system. Can Claude Code use them?**
MCP is the way to give Claude Code more information of this kind, including connections to ticket management systems and error logs.

**Does every developer have to set up those MCP connections?**
A better approach is to assign the job to a single central team. That team configures the MCP servers and commits a `.mcp.json` configuration to the codebase, which extends the benefit to all users.

**How does Claude Code learn our conventions?**
Put them in documentation. Add a CLAUDE.md file to each repository to describe the codebase and its coding standards. Since CLAUDE.md files can be deployed at more than one level, shared guidance can also go in an organization-wide file.